The `--profile` flag, given the value `cma-server`, tells `ant` CLI commands to use the profile saved when a developer logged in to a self-hosted Claude Managed Agents server. It applies to commands other than `ant beta:worker`, which ignore the flag. Those other commands stop using the active profile after `ant auth logout`. From then on, if `ANTHROPIC_BASE_URL` is unset, a request and any data in it can go to `api.anthropic.com` instead of the server.